A handover note at a sailing-equipment shop reads, "Disconnected from Claude, so the bucket should be blank now." The incoming developer opens the Amazon S3 bucket and finds plenty of files.

The note's author deleted the bucket's storage destination in Enterprise Frontier Safeguards (EFS, in beta) on Claude Platform. That action ends Anthropic's use of the bucket and removes nothing from it. Transcripts, Safety Cases, and the team's responses can all still be present, and anyone with access to both the bucket and its key is able to read them.

The corrected note should say that the contents are still there. It should also say that the bucket has to be emptied, earlier file versions included, before anyone uses it for EFS customer-owned storage again.